Warp's advice on improver loops addresses whether to run one loop for all agents or one per agent. An improver is an observer agent that proposes edits to another agent's skill file based on human feedback. The Warp team recommends meeting in the middle: a templated base loop captures the overlap across agents, and domain-specific weights are layered on top. A handful of improvers can each own one loop, but a hundred should share.